**I was chatting privately with @Claude in Slack and it stopped, citing my "individual extra usage limit." I thought everything in Slack came out of a shared company pool?**

One-to-one DMs work differently. In a one-to-one DM with Claude Tag, usage is billed to your own seat. When your own extra usage limit is the cap, Claude posts:

> You've reached your individual extra usage limit, so I couldn't finish this turn. A Claude.ai organization owner can raise your limit in Claude.ai admin settings (Usage), or it resets when your next usage period starts. Once either happens, mention me to retry.

The limit in that message belongs to you. The organization's extra usage limit and the Claude Tag spend limit each produce their own, differently worded message.